**Interview prep: five questions about Claude on Amazon Bedrock, with model answers**

All five concern the `bedrock-runtime` endpoint, which serves Claude through the `InvokeModel` and `Converse` APIs.

**1. A Java deployment already sets `AWS_BEARER_TOKEN_BEDROCK`. How does Anthropic's Java SDK use it?**
Build the client on the environment-reading backend:

```java
AnthropicClient client = AnthropicOkHttpClient.builder()
    .backend(BedrockBackend.fromEnv())
    .build();
```

To supply the bearer token in code, hand `.backend(...)` the result of `BedrockBackend.builder().apiKey("your-bearer-token").region(Region.US_WEST_2).build()`.

**2. What does a Rust client need for `us.anthropic.claude-opus-4-6-v1` with a bearer token?**
It needs three builder calls after `from_env()`. The third is required for models numbered 4.6 or lower.

```rust
let client = bedrock::ClientBuilder::from_env()
    .auth(bedrock::Auth::ApiKey("your-bearer-token".into()))
    .region("us-west-2")
    .default_header("anthropic-version", "bedrock-2023-05-31")
    .build()?;
```

The request then goes out with `client.messages().create(params).await?`, where `params` is a `MessageCreateParams` value.

**3. How would you fall back from one model to another?**
Use the client-side fallback pattern. Server-side fallback relies on the `fallbacks` parameter, which `bedrock-runtime` doesn't support.

**4. How do token counting and user profiles differ here?**
Token counts come from Amazon Bedrock's `CountTokens` API, called with an AWS SDK and available on select models. User profiles require a model that accepts a user profile ID, and the ID is sent in the request body. A header is the wrong place for it.

**5. You're asked about a feature you can't place. Where do you look?**
Start at the Features overview, open that feature's page and read Availability. The line to find reads Amazon Bedrock (`bedrock-runtime`).